The LLM ATT&CK Navigator is the subject of an Anthropic analysis dated June 3, 2026, titled "Mapping AI-enabled cyber threats: Insights from the LLM ATT&CK Navigator." The analysis mapped a year of real-world AI-enabled cyberattacks onto the MITRE ATT&CK framework. Its stated aim was to show how threat actors are weaponizing AI.